What belongs in the handoff email? A developer at a library-catalog search vendor is sending instructions to a university that will hold its own Google Cloud Storage bucket, and she wants the university's engineers to do neither too much nor too little.

With Enterprise Frontier Safeguards (EFS) on Claude Platform, the package has three parts: the Cloud Storage setup steps, the Terraform file, and the two `terraform` commands from the Claude Console. Those commands carry the university's user profile ID, so she passes along the ones that the Console shows for this customer.

The email also sets the boundaries. The university does only the Google Cloud steps, using the file and commands that she provides. Everything else in the setup steps is the vendor's work. If something fails, the university brings the failure to the vendor.